SEP-2133, the Model Context Protocol (MCP) Extensions proposal created 2025-01-21, says that extensions SHOULD document their approach to backwards compatibility and stability. As one example, an extension MAY advertise itself as "experimental", which indicates that it may break without notice. The documentation is a recommendation (SHOULD) and the label is optional (MAY). Extensions in this sense are optional additions beyond the core protocol. SEP-2133 is Final and preserved as a record of the accepted design, so the current MCP specification is authoritative.